**Choosing where an agent server sends model requests**

Model requests go to Anthropic unless the customer picks a different provider. That default describes the server in self-hosted Claude Managed Agents, the option in which a customer operates the complete Managed Agents service and keeps agents, sessions, and session history on its own infrastructure. Getting started requires asking for access, and the contact for that request is the customer's Anthropic account team.